**Upload succeeded, Messages request rejected for size**

Two separate size checks apply to a file on the Claude API. The Files API enforces 500 MB per file at upload. A Messages request that references the `file_id` must also fit the file within the context window. A text log of 500 MB passes the first check and fails the second, and `/v1/messages` responds with status 400. That response is the "exceeds context window size" error.